A platform lead at a logistics company wants her developers to sign in with company accounts when they use Claude Code, with every model request going through the firm's Google Cloud project. She is looking for a reference layout before she designs her own.

Claude apps gateway fits. Claude Code clients connect to it over HTTPS, it signs users in through an identity provider, and it forwards model requests upstream. The Claude Code docs include a Google Cloud walkthrough that runs the gateway container on either Cloud Run or GKE, with Google Cloud's Agent Platform as the model upstream.

She should treat that walkthrough as a working example for customer-managed infrastructure. It is not a supported production deployment. Its purpose is to show how the pieces fit together, so she can study it and then adapt it to her own environment.